**Q: Two of my Claude Code sessions had been replying back and forth for ages, then one got "a relay loop between sessions was cut". How do I get them talking again?**

Type the next instruction into one of the sessions yourself. That reason appears when a recipient's inbox drops a cross-session message because it continued a long chain of replies that Claude Code can cut off, such as a chain that includes a session beyond this machine. A message that Claude sends in response to a prompt you typed begins a new chain, so your input is what restarts the exchange. Assume the recipient never read the dropped message, and put anything it still needs into your instruction.